A log file that is emptied every time the OpenTelemetry Collector starts points to a file exporter with no rotation configured. For Claude Desktop on third-party (3P) logs, three values control how files are kept. To begin a fresh file at a given size, use `max_megabytes`. To keep any number of earlier files, use `max_backups: 0`. To remove earlier files after a set number of days, use `max_days`. All three sit under the exporter's `rotation` key:

```yaml
file/claude:
  path: /var/log/claude-otlp/logs.jsonl
  rotation:
    max_megabytes: 100
    max_backups: 0
    max_days: <days>
```